A platform engineer named Tomás added his team's plugin marketplace to Claude Code's managed settings some months ago. After the fleet moved to a newer Claude Desktop on third-party (3P), the team's plugins began refreshing themselves in local Code sessions. Tomás wants that one catalog to hold still while other catalogs carry on as before.

The cause is a default that applies in Claude Desktop 20.24353.0 or later: a marketplace in Claude Code's managed settings has auto-update on unless it is pinned to a commit, meaning that its `ref` is a full commit SHA.

Tomás has two ways to hold it. He can set the marketplace's `ref` to a full commit SHA, so the default no longer applies. He can also switch auto-update off for that single marketplace by adding this to its entry:

```json
"autoUpdate": false
```